`HOST` sets the bind address for the Node server in the Chat SDK × Claude Managed Agents quickstart. Its default, `127.0.0.1`, is loopback-only on purpose. A VM or container works as a deployment target once `HOST` is set to the bind address and the server is launched with:

```bash
npm start
```

More generally, the quickstart can be deployed anywhere that lets a response stream stay open for minutes.